**Decision guide: claude-code-playground demos or claude-quickstarts?**

Two GitHub repositories under the `anthropics` organization serve different needs, and the README in the `demos` directory of anthropics/claude-code-playground draws the line between them.

**You want a starter template to fork.** Go to anthropics/claude-quickstarts (https://github.com/anthropics/claude-quickstarts). The playground's demos are explicitly not starter templates, and their README sends anyone looking for one to claude-quickstarts.

**You want to see what Claude did and how it was prompted.** Open `demos` in anthropics/claude-code-playground. The Anthropic DevRel team, which maintains the repository, calls these entries "art-of-the-possible" demos. Each one pairs a finished result with the story of how it was made, so that a reader can follow both Claude's output and the team's prompting.

**You want to know which model and prompts produced a result.** The playground demos record this. Every demo sits in a folder of its own and follows the template `_template/README.md`, which covers the model used, the prompts, and what did not work. Only publicly available models are used.

**You need something supported and guaranteed to run.** The playground does not offer that. It is not an official Anthropic product, and its entries come as-is, with no support. The DevRel team warns that examples may break as Claude Code, the Claude API and the models change.

**You are looking for official best practice.** The playground disclaims that role too. Its README asks readers to treat the contents as "here is what we did", not "here is what you should do".